**Question:** Why is the linked-customer status example for Claude Platform OAuth raw cURL? I expected an SDK snippet.

**Answer:** The check depends on the `oauth_app_id` query parameter, your app's client ID, and the Anthropic SDK doesn't send it on `GET /v1/user_profiles/{id}`. Anthropic's sample for this beta feature therefore goes straight over HTTP with three headers:

```bash
curl "https://api.anthropic.com/v1/user_profiles/uprof_01HV9Z?oauth_app_id=clid_01ABcDeFgHiJkLmNoPqRsTuV" \
  -H "authorization: Bearer $ANTHROPIC_AUTH_TOKEN" \
  -H "anthropic-version: 2026-10-21" \
  -H "anthropic-beta: user-profiles-search-2026-08-30"
```

Swap in your customer's user profile ID and your own client ID. `ANTHROPIC_AUTH_TOKEN` holds the access token of your app's operator service account. Define that variable only where cURL runs, because the SDK and CLI would use it in place of Workload Identity Federation.